A finished draft of a Skill is not yet ready for approval. Someone other than its author should review it, the security review must follow the checklist (reading all directory content and checking for hardcoded credentials, among other steps), and an evaluation suite must exist. The writing itself should follow authoring best practices. These conditions belong to the create and review stage that enterprises apply to Agent Skills for Claude.